**Q: How do I let my Agent SDK agent read, edit and run things without asking for approval each time?**

List those tools in the allowed tools option. In the Claude Agent SDK it is `allowed_tools` in Python and `allowedTools` in TypeScript. Tools named there are auto-approved with no prompting, which lets the agent run autonomously.

Python:

```python
options = ClaudeAgentOptions(
    allowed_tools=["Read", "Edit", "Bash", "Glob", "Grep"],
)
```

TypeScript, inside the `options` object passed to `query()`:

```typescript
allowedTools: ["Read", "Edit", "Bash", "Glob", "Grep"]
```

That set suits a job such as finding and fixing a bug behind failing tests. For an unattended run, also set a turn limit (`max_turns` in Python, `maxTurns` in TypeScript) to prevent runaway sessions.